A result from Claude's code execution tool may describe a run's output or an error, and Go code should not assume which one it holds. The Anthropic Go SDK models the content of a `BashCodeExecutionToolResultBlock` as a union for these variants. Identify the variant before touching any other field of `Content`. The field that tells them apart is `b.Content.Type`, used here as an early guard.

```go
for _, block := range response.Content {
    b, ok := block.AsAny().(anthropic.BashCodeExecutionToolResultBlock)
    if !ok {
        continue
    }
    if b.Content.Type != "bash_code_execution_result" {
        fmt.Println("error:", b.Content.ErrorCode)
        continue
    }
    fmt.Println(b.Content.Stdout)
}
```